Copy Any Design, WeInc's plugin for Claude, can rebuild a website that the user already owns, with a request such as "Rebuild my website on WeInc". In that case the user's own words and pictures are kept. This has a condition: WeInc first confirms that the site belongs to the user.